A data engineer's first call in a new conversation started a container. The reply stopped early, the client tried to continue it unattended, and he abandoned that stream when a deadline hit. Before retrying, he needs to know what is left over.

On a message thread (beta) in the Anthropic Go SDK, automatic resumes come from `betaresumption.WithResumes` or `ResumeIf` on the client. After one fails or its stream is left, the thread keeps that call's container, and its `System` and `Tools` if the call created the thread. Because his call started the container, he clears `thread.Params.Container` before trying again, or sets it to just its `Skills` if it has any. The retry starts the call over, so output is billed again and tools can run again.